**The reported position points too early**

You look up the position from a Claude API prefix check error in your `messages` array and find no matching thinking block there. The likely reason is merging: for a history sent to `claude-sonnet-5-6`, the "bound to a different conversation" error folds `role: "system"` messages and consecutive same-role messages into the message ahead of them, so its number can fall below your real index. No such folding happens in the other place the API reports blocks, where each message gets its own count: the `path` field of an `input_transformations` entry.